Too much reasoning before replies can be tackled through a prompt or through the effort level, and for one model the order is spelled out: change the setting first, add prompt text second. The setting to try is `low` effort. The prompt, needed only when thinking has to come down further, is the one Anthropic tested on that model. This sequence applies to Claude Sonnet 5.6 on the Claude API.